**Running Claude Code without saving a transcript**

Normally Claude Code records every session to a transcript file on disk. When one throwaway non-interactive run shouldn't leave such a file, add the CLI flag `--no-session-persistence` to the `claude -p` command. When writes should be suppressed more broadly, across interactive use, `-p` runs, and Agent SDK sessions alike, the tool is the environment variable `CLAUDE_CODE_SKIP_PROMPT_HISTORY`.